Keep-alive requests for Claude's 5-minute prompt cache, which replay the last request with `max_tokens: 0`, follow a 4-minute schedule. Send the first within 4 minutes of the previous request's start, then repeat every 4 minutes until the next turn arrives or the session ends. Timing counts from the start because the 5-minute lifetime runs from there. After expiry, the next request of any kind, keep-alives included, re-writes the prefix at the cache write price.